To direct one of its end customers to the Verification Portal, a platform on the Claude API creates a link for the user profile under which that customer is registered. The request names the profile by ID and posts to the `action_urls` path beneath it:

```
POST /v1/user_profiles/{user_profile_id}/action_urls
```

In the beta User Profiles API this operation is called Create Action URL.